**I've used claude.ai and the apps for a good while. Where do the Console and API fit in? Are they a section of the chat site or something else?**

They are something else. The Claude Console / API is an interface in its own right, and Anthropic treats it as one of five ways to access Claude. The remaining four are the ones you probably recognize already: Chat at claude.ai, Claude for iOS, Claude for Android, and Claude Desktop.

The separation extends to payment. Holding a paid Claude subscription on the Pro, Max, Team, or Enterprise plan doesn't cover the Claude API and Console, and using them means paying separately.